**Worked Example: Routings and Actuals in data-consolidate**

Suppose a plant runs the data-consolidate skill from Claude for Manufacturing to build a dataset before quoting a job. The skill reads routings, which list a part's operations, and closed-job operation actuals, the times recorded against finished jobs. Four situations come up, and the skill's instructions settle each.

*The time units disagree.* One part's routing is expressed in minutes while its actuals are in hours. Claude is told to flag both rows and to convert nothing in the dataset. This is a case of a wider rule: wherever units differ between sources, the values are flagged and not summed. The data quality report names both units for each time-unit flag.

*Two results match too closely.* Two work orders agree to the hundredth of an hour per piece. The skill says this "is the backflush check, not a good week." The rows get the `probable_standard` flag, and the report shows the arithmetic that set it.

*A routing carries no revision.* Its revision is treated as unknown. The skill never assumes that an unlabelled routing is the current one.

*Routing data is absent altogether.* In a variant of the run, there is neither a routing connector nor a routing file. The `routings` tab is then named as missing, because an empty tab would read as "this part has no operations." The `operation_actuals` tab is handled the same way. Claude also gives one line on the quoting rungs, meaning the starting points for an estimate, that the gap removes. Without routings, the `quote-build` skill starts at closed-job actuals. Lacking both routings and actuals, it starts at a geometry-derived or first-principles estimate.